A gardening shop's chat assistant, built on Claude Sonnet 5, has web search tools available but seldom calls them. A customer asks about this week's frost warnings and gets general advice with no lookup. The system prompt describes the shop's products and never mentions searching.

Prompting is one way to get more tool use from Claude Sonnet 5. The developer should instruct the model explicitly about when to use its tools and how to use them properly. When web search is the neglected tool, the prompt should spell out both the reason for searching and the method. The shop could add:

```text
Use web search whenever a question depends on current conditions such as weather, because these change daily. Include the customer's region in the query and base your advice on the results.
```

That text names the trigger, the reason and the way to search.